**Can PingFederate provision accounts into Claude over SCIM, and what do I point it at?**

It can, provided you are on a Claude Enterprise plan or in an eligible Console organization, because SCIM provisioning is restricted to those. In PingFederate, configure an outbound provisioning channel that targets the SCIM endpoint shown in the WorkOS setup flow. That flow is the single sign-on setup in Claude's Identity and access settings, at claude.ai/admin-settings/identity for Enterprise plans or platform.claude.com/settings/identity for Console organizations. Team plans don't have SCIM and can use JIT provisioning instead. PingFederate configurations vary significantly by version and deployment, so contact Claude's Support team for guidance specific to PingFederate.